Suppose a Python script calls Claude Opus 5.6 through the Messages API and should spend tokens at a level the developer chooses. Leaving the choice out is allowed, and the model then falls back to its own default. Making it explicit takes one extra argument to `client.messages.create`, a dictionary that holds the level:

```python
client = anthropic.Anthropic()

response = client.messages.create(
    model="claude-opus-5-6",
    max_tokens=4096,
    messages=[{"role": "user", "content": "Summarize the pros and cons of monorepos"}],
    output_config={"effort": "medium"},
)
```

That request field is `output_config.effort`, the Messages API form of the effort parameter.